Hooks were released in Claude Code version 1.0.38. In the changelog entry, Anthropic gave "Special thanks to community input" in GitHub issue #712 of the anthropics/claude-code repository, found at https://github.com/anthropics/claude-code/issues/712. Documentation for the hooks feature of Claude Code, the agentic coding tool that runs in the terminal, is at https://code.claude.com/docs/en/hooks.